Suppose a local directory named `example_skill` holds a `SKILL.md` file and should become a custom skill that Claude Managed Agents (beta) can attach. In the Anthropic Python SDK, the helper `files_from_dir` supplies that directory's files, and the upload call is `client.skills.create`. Afterward, `skill.id` gives the identifier for attaching the skill, while `skill.latest_version_id` identifies its latest version.

```python
import anthropic
from anthropic.lib import files_from_dir

client = anthropic.Anthropic()
skill = client.skills.create(files=files_from_dir("example_skill"))

print(skill.id)
print(skill.latest_version_id)
```